The product manager for an online fitness studio has a wish list for classes held in the browser: sharp instructor video, a grid showing many members, swappable backdrops and quieter audio. He needs to know which items depend on extra setup.

All of them do. According to the Meeting SDK Web reference in the Zoom plugin, part of Anthropic's knowledge-work-plugins repository, these features require SharedArrayBuffer, a web API for shared memory in JavaScript:

- 720p (HD) video sending
- 1080p video for webinar attendees
- Gallery view of up to 25 videos
- Virtual backgrounds
- Background noise suppression
- Sharing tab audio (Chrome/Edge)

Zoom relies on SharedArrayBuffer here because it significantly improves performance for WebAssembly-based features. To get these features, his team has to enable cross-origin isolation, which SharedArrayBuffer requires; the recommended method is to send specific HTTP headers from the server.